Greta maintains internal tooling for a games studio. She was about to spend a week wiring her team's coding agent to their package and build platform by hand, piece by piece, and she wonders whether a ready-made bundle exists and how much of the platform it reaches.

The studio uses JFrog, so the JFrog plugin for Claude Code is the candidate. The plugin integrates two things, JFrog Platform Skills and MCP tools, and it does so with what its listing calls "simple authentication." On reach, the listing claims "reliable, native access to the entire JFrog Platform." Those descriptions are the listing's own words about the plugin, which is made by JFrog.

Greta can install it in Claude Code with one command:

```
claude plugin install jfrog@claude-plugins-official
```

After she authenticates, relevant requests that she makes to Claude Code are routed through JFrog for action.